Debugging a language-school timetable bot, a developer wants log lines that show both which family of tools a call belongs to and which action was requested. She has been guessing the family from the action's spelling.

Claude Platform's browser use tool (`browser_toolset_20260801`) supplies both values. Each member `tool_use` block from Claude carries `"toolset_name": "browser"`, while `name` identifies the individual member tool:

```json
{
  "type": "tool_use",
  "id": "toolu_01NRLabsLyVHZPKxbKvkfSMn",
  "name": "navigate",
  "toolset_name": "browser",
  "input": { "url": "https://example.com/docs" }
}
```

The field travels in both directions. When the bot has run the call in its browser, it echoes the same value on the matching `tool_result`:

```json
{
  "type": "tool_result",
  "tool_use_id": "toolu_01NRLabsLyVHZPKxbKvkfSMn",
  "toolset_name": "browser",
  "content": [{ "type": "text", "text": "Navigated to https://example.com/docs" }]
}
```

Her log can print `toolset_name` for the family and `name` for the action.